**The `skill://` URI scheme**

`skill://` is the URI scheme that Model Context Protocol (MCP) servers SHOULD use for skills under the Skills extension, as in `skill://code-review/SKILL.md`. It is a recommendation and not a requirement, so a server MAY use another scheme. Host applications MUST NOT identify a resource as a skill solely by its URI scheme.